**Two meanings of `404` in project tags, and the test that separates them**

`404` from the Claude Admin API's project tags beta can mean either of two things. On a request for one project or one tag key, it says that the API can't find that item, so check the ID. It can also mean that the endpoints aren't available to the request at all. To tell which, list your tag keys with the same Admin API key and headers. A `404` on that listing points to unavailable endpoints. One exception to the ID check is a project created moments ago, whose `404` can be temporary.